**Q: I can get a total per member for our Claude Enterprise org, but I want to see it day by day. How?**

Add `time_bucket_width="1d"` to the cost query in the Usage and Cost Analytics API. This Python call covers two weeks:

```python
client = anthropic.Anthropic()

cost_rows = client.beta.organization.analytics.cost.list(
    starting_at="2026-06-09T00:00:00Z",
    ending_at="2026-06-23T00:00:00Z",
    time_bucket_width="1d",
    actor_types=["user_actor"],
    group_by=["actor"],
    limit=1000,
)
```

A member now gets one row per day on which they had usage, and the row's `starting_at` tells you the day. Expect gaps where someone was idle. Read through all pages so that every member's series is complete. The key needs the `read:analytics` scope.